**We've allowed the Anthropic hostnames. What else has to be reachable to install or upgrade the Claude Enterprise MCP tunnel stack?**

Two more sets of outbound connections matter, both on TCP 443. For the install or upgrade itself, Helm, your cluster nodes, and Docker need to reach `us-docker.pkg.dev`, or your own registry mirror if you use one. For verification with cosign, which takes place before an install or upgrade, cosign needs to reach `us-docker.pkg.dev` and `tuf-repo-cdn.sigstore.dev`. Note the difference if you run a mirror: the mirror is an alternative destination for Helm, cluster nodes, and Docker, while cosign's destinations are the two public hostnames. These connections are used around install and upgrade time, unlike the tunnel client's long-lived runtime connections.